# Worked example: three failures in one Claude Tag thread

Priya, an engineer, is investigating a slow report with Claude Tag, the Claude app she mentions as `@Claude` in her team's Slack channel. She hits three failures, and each has a different cause.

**A vendor link won't open.** She pastes the URL of a vendor's tuning guide, and Claude says the website isn't allowed. Links are opened from the channel's sandbox, the isolated workspace where Claude runs, and the sandbox can reach only websites that her organization's setup allows. Changing the web search setting would have no effect on this. Priya sends the link to the admin who manages the organization's Claude account at claude.ai, and in the meantime asks Claude to search for the page. After the admin allows the website, she retries. Had it still been blocked, her next step would have been a fresh thread.

**The database times out.** Next she asks Claude to query the database over its native wire protocol, then to reach the host over SSH. Neither works. Claude Tag's Agent Proxy carries only HTTP and HTTPS, so other protocols can't get to any host, and this isn't a connection an admin can add. The service does expose an HTTP API, so she asks the admin to add a connection for that.

**A message bounces.** A follow-up comes back with "That message didn't get through to Claude." This is a rate limit: requests arrived faster than Claude accepts them at that moment. A notice beginning "Rate-limited delivering that message" means the same thing. Raising the spend limit wouldn't clear it, so Priya waits a few seconds and sends the message again.